`expression` and `timezone` are the fields you define inside the `schedule` of a scheduled deployment, the Claude Managed Agents (beta) resource that starts agent sessions on a recurring cadence. The `expression` is standard POSIX cron with five positions in this order: minute, hour, day-of-month, month, day-of-week. The `timezone` is an IANA identifier. The Claude Console can generate a cron expression for you and validate one you wrote.

```json
{
  "type": "cron",
  "expression": "0 20 * * 5",
  "timezone": "America/Los_Angeles"
}
```